**Protected Resource Metadata document of an MCP server**

The Protected Resource Metadata (PRM) document is the JSON that a client fetches to learn which authorization servers an MCP server trusts. It is part of the OAuth flow for HTTP-based transports in the Model Context Protocol (MCP), version 2026-07-28. Its `authorization_servers` array must contain at least one entry.

```json
{
  "resource": "https://your-server.com/mcp",
  "authorization_servers": ["https://auth.your-server.com"],
  "scopes_supported": ["mcp:tools"]
}
```